**Q: I'm reviewing logging for our Claude for M365 rollout. When the add-in crashes, what does the log entry say and where does it go?**

A crash log record follows the add-in's other logs, so it goes either to Anthropic or to your organization's custom OpenTelemetry collector. It contains the error type, any HTTP status, the location in the add-in's code, the add-in's version, and a session ID. The error text itself is left out.

Whether it is sent depends on the deployment. With a Claude account sign-in, the add-in sends the record only when the organization's settings have loaded and allow third-party analytics. In third-party platform deployments, it is sent unless you manage the add-in from the Enterprise Admin Console.